**`client.beta().files().list()` in the Anthropic Java SDK**

This method lists files through the beta Files service. In Anthropic Java SDK 2.59.0 (2026-08-27) it began returning a `FileListPage` over a `FileListPageResponse` with `data()` and `nextPage()`, and `FileListParams` began paginating with `page()` and `ids()`. The earlier design had `hasMore()`, `firstId()` and `lastId()` on both the page and the response, with `beforeId()` and `afterId()` for paging. `autoPager()` was unchanged.

```java
FileListPage page = client.beta().files().list();
```